Teams that run Kubernetes use Helm to deploy the containers that link their private Model Context Protocol (MCP) servers to claude.ai, and teams with a Linux host use Docker Compose. A deployment usually contains a tunnel client named `tunnel-client`, a proxy named `mcp-proxy` and a setup component named `setup`. In Claude Enterprise MCP tunnels, one such deployment in a cluster or on a host is called an install.